**Q: The listener-creator skill in the email-agent demo reads like a working guide rather than a complete reference. I'm guessing there's a fuller spec somewhere in the project?**

Your guess is right. The listener-creator skill, in the email-agent demo of Anthropic's claude-agent-sdk-demos repository, refers to `LISTENERS_SPEC.md` in the project root as the full specification for listeners, the TypeScript files that monitor email events and run custom logic. The skill says that file has complete details on five topics: all event types, complete type definitions, the ListenersManager implementation, advanced examples, and error handling patterns. Go to `LISTENERS_SPEC.md` when you need, for example, a complete type definition or more on error handling than the skill's advice to use try-catch when appropriate.